A game developer runs Claude Code on a desktop, a laptop and a build machine. Looking over the names of her sessions, she wants to see at once which computer each one belongs to.

For Remote Control sessions, Claude Code 2.1.92 changed the naming so that the machine's hostname is the default prefix. On a computer whose hostname is `myhost`, a session name looks like this:

```
myhost-graceful-unicorn
```

As long as her three machines have different hostnames, the start of each name tells her where the session runs. The build machine's hostname is a string of digits that she never remembers, so she replaces the prefix there. The flag that overrides the default is `--remote-control-session-name-prefix`.